**`npx cloudflared tunnel` for testing an MCP App with Claude**

`npx cloudflared tunnel --url http://localhost:3001` exposes a locally running MCP App server to the internet so that it can be tested with Claude. An MCP App is an interactive UI served by a Model Context Protocol server. Run the command in a separate terminal from the server:

```bash
npx cloudflared tunnel --url http://localhost:3001
```

Copy the URL that it generates and append `/mcp`, which gives an address like `https://random-name.trycloudflare.com/mcp`.